**Worked example: choosing a Claude model for a ticket-tagging service**

A team plans a service that assigns a category to each incoming support ticket. It begins by weighing the three criteria for Claude model selection.

*Capabilities.* The task is straightforward: read a short message and pick a label.
*Speed.* Tags should appear almost as soon as a ticket arrives.
*Cost.* The team budgets for development and for production, where volume will be high.

High volume, a simple task, tight latency, and cost sensitivity all match the efficiency-first approach, which also suits early prototyping. Its advantages are fast iteration and cheaper development, and it often proves sufficient. The team therefore implements on Claude Haiku 5.5, tests the use case thoroughly, and checks whether performance meets its requirements. It agrees to upgrade only if a specific capability gap makes that necessary.

Later the team adds a feature that analyzes ticket data and drafts written summaries. Data analysis and content creation are example uses for Claude Sonnet 5.6, the suggested starting point when well-scoped coding, agent, or enterprise workloads need speed and capability together. That makes it a reasonable candidate for the new feature.

To settle the matter, the team builds benchmark tests for the feature, treating the evaluation set as the most important part of the decision. It runs its actual prompts and data through Claude Haiku 5.5 and Claude Sonnet 5.6, compares accuracy, response quality, and edge-case handling, and then sets the performance difference against the cost difference.